**Too many terminal windows to watch**

Sofia works on a booking platform and has four Claude Code sessions going at once, each on a different piece of work. She started each in its own terminal with a command such as this one, which gives the session a git worktree, meaning a separate checkout on its own branch:

```bash
claude --worktree feature-auth
```

The edits stay apart, but she now spends her time flipping between windows to see how each session is doing, and she has resorted to tiling them across a second monitor.

The Claude Code feature for this problem is background agents. They let her monitor parallel sessions from one screen instead of from separate terminals. The two features answer different needs: worktrees keep concurrent edits from colliding, and background agents give her a single place to watch.